Subagent rows in Claude Code have always had the default look since version 2.1.323, which was released on November 12, 2026. A leftover key in a settings file does not change that look, and such a file continues to load the way it previously did. The key belonged to a setting that the release removed, `subagentStatusLine`.